The `description` field in a Model Context Protocol (MCP) server's `serverInfo` is meant for display and logging. It is not addressed to the model. In protocol version 2026-07-28, a server that wants to tell the model how to use it as a whole returns `instructions` in its `server/discover` result, which the AI application can add to the model's context. Even then the model might not see or follow that text, so the server's code must enforce permissions and limits.